# Video Container Versus Share Render in Zoom Meeting SDK Custom UI Mode

When a Windows app uses the Zoom Meeting SDK's Custom UI mode, in which the app supplies its own meeting window, the SDK can place two kinds of child window (HWND) inside it: one for participant video and one for screen share content. They differ most in how they cope with window movement.

| | Video container | Share render |
|---|---|---|
| Created by | `CreateVideoContainer(hParentWnd, rc)` | `CreateShareRender()` |
| Interface | `ICustomizedVideoContainer` | `ICustomizedShareRender` |
| Surface | One surface holding all video | Separate D3D surface for shared content |
| `HandleWindowsMoveMsg()` | Not present | Present and required for DWM resync |

**The video container.** Its child HWND is hidden from the app's direct management. The SDK owns the window's WndProc and binds a D3D11 swap chain to it. Inside it, video elements such as Active and Normal elements are logical regions of a single D3D surface, not windows. `SetPos(RECT)` tells the SDK's compositor where each video texture belongs within the container.

**The share render.** A Direct3D swap chain's presentation is tied to the window's screen position through DWM (Desktop Window Manager) composition. Moving the parent window carries the child HWND along automatically, yet the swap chain may not refresh its DWM surface coordinates right away. The result is "ghost frame" or "stale composition" artifacts. This method makes the SDK force a re-present at the new coordinates:

```cpp
// On ICustomizedShareRender only
virtual SDKError HandleWindowsMoveMsg() = 0;
```

As for why the video container lacks the method, the Zoom plugin for Claude offers a likely explanation rather than a confirmed one: the container probably handles moves internally or uses the FLIP model, which doesn't have this issue.